**Test cases come first when evaluating Claude as a classifier**

Before measuring how well Claude performs at classification, a developer needed test cases to run and guidance on how to write them. The July 2, 2024 Claude Cookbook guide on retrieval augmented generation listed these as the two steps ahead of a classification evaluation, and building a strong input prompt was not counted among them. The resource named for that guidance was Anthropic's guide to developing test cases.